**Worked example: resolving placeholders in Bio-Research plugin files**

Suppose a researcher is reading through the files of the Bio-Research plugin, which sits in the `bio-research` folder of Anthropic's anthropics/knowledge-work-plugins repository, and comes across three unfamiliar strings:

```
~~chemical database
~~clinical trials
~~journal access
```

**Step 1: Recognize the pattern.** Each string follows the form `~~category`. The plugin's files use this form as a placeholder for whatever tool the user connects in that category. The example in CONNECTORS.md is `~~literature`, which might mean PubMed, bioRxiv, or any other literature source with an MCP server. MCP servers are the plugin's integrations with data sources and tools.

**Step 2: Find the included server for each placeholder.** The connector table in CONNECTORS.md gives one included server for each of these three categories. ChEMBL is included for `~~chemical database`, ClinicalTrials.gov for `~~clinical trials`, and Wiley Scholar Gateway for `~~journal access`.

**Step 3: Check the other options.** The same table names alternatives. PubChem and DrugBank appear beside ChEMBL. The EU Clinical Trials Register is the one other option beside ClinicalTrials.gov. Elsevier and Springer Nature appear beside Wiley Scholar Gateway.

**Step 4: Read the placeholder against what is connected.** If the researcher uses the included servers, `~~chemical database` refers to ChEMBL. If the researcher has connected PubChem in that category instead, the same placeholder refers to PubChem, because its meaning comes from the tool that the user connects.